The content blocks in a reply from Claude reach the rest of the Rust client in the Model Context Protocol (MCP) client tutorial without modification, as a `Vec<Value>`. On a successful HTTP status, the response body is deserialized with `serde_json::from_str`, and a parsing failure is reported as "Unable to parse the Anthropic response". The target of that deserialization is the `MessagesResponse` type, and the method returning its blocks is `request_model`.

```rust
let parsed: MessagesResponse =
    serde_json::from_str(&body).context("Unable to parse the Anthropic response")?;
Ok(parsed.content)
```